A plant manager rolling out Claude for Manufacturing knows his data is incomplete, and he asks which gaps would weaken the advice his estimators get on whether to quote a job.

The bid/no-bid reference of the plugin's `customer-inquiry-intake` skill names two degradations, meaning cases where the recommendation runs with an input missing. The first is having no capability profile, the record of materials, processes, size envelope, demonstrated tolerance capability and certifications captured during `onboarding`. The second is having no cost history from closed work orders. Both must be stated in the recommendation and never left silent. Without a profile, it says that it is constraint-free. Without cost history, it says that it scored on capability and dates alone.